**Our coding agent on the Claude API shows three problems: outdated tool output cluttering the history, sessions that approach the context window limit, and no recall of last week's work. One bug or three?**

Three, and each has its own pattern. Old tool results and finished thinking blocks accumulating over many turns are a job for context editing, which clears them from the transcript. A conversation likely to reach or exceed the context window limit needs compaction, which summarizes earlier context on the server; be careful with `response.content` handling when you use it. Recall of last week's work needs memory, where Claude reads and writes files that outlive a single conversation. Adopting all three at once is normal, since many long-running agents do exactly that.